A nonprofit's volunteer administrator maintains the organization's Zoom Phone account. Unwanted callers should be stopped at the level of the whole account, and one entry created last month needs a correction.

Account-level inbound block rules in the Zoom Phone API are handled by four operations under the Inbound Blocked List tag:

```
GET    /phone/inbound_blocked/rules                   ListAccountLevelInboundBlockRules
POST   /phone/inbound_blocked/rules                   AddAccountLevelInboundBlockRules
DELETE /phone/inbound_blocked/rules                   DeleteAccountLevelInboundBlockRules
PATCH  /phone/inbound_blocked/rules/{blockedRuleId}   UpdateAccountLevelInboundBlockRule
```

Listing, adding and deleting all use the same path, `/phone/inbound_blocked/rules`, with no ID in it. Only the update takes a `blockedRuleId` in the path, and its operation ID ends in the singular "Rule". The administrator corrects last month's entry with that PATCH call and creates new entries with POST. These details come from the Phone reference file of the partner-built Zoom plugin in the anthropics/knowledge-work-plugins repository.